A board meeting is two days away, and an animation studio wants its storyboard-packaging agent live by then. The plan is to start with unrestricted network access and tighten it next month, once artists have built up work in their sessions.

Tightening later has a cost in self-hosted Claude Managed Agents on Kubernetes. After `egress.mode` changes to or from `closed` or `gateway`, existing sandboxes stop working, and replacing them deletes their `/workspace` files. A move from `publicInternet` to `gateway` is such a change, so the mode is chosen before real sessions run.

The agent's commands need only one asset host, which points to `gateway`. The studio hasn't installed the sandboxes yet, so it can begin in that mode. It follows the steps for turning on the egress gateway and, in the last `helm` command of those steps, replaces `upgrade` with `install`.